**Q: New to Claude Code here. I keep seeing "Monitor" mentioned. What does that tool actually do, and how does Claude see what's going on?**

Monitor is a Claude Code tool that lets Claude watch logs and status as they change. It starts a command in the background, and each line that the command outputs is fed back to Claude. Take a build that prints its progress line by line: when Monitor runs that command, every printed line reaches Claude, and Claude can respond when something happens. Two parts define the tool, then. The command runs in the background, and its output is delivered to Claude one line at a time.